Two elementary teachers who share a planning period, one in kindergarten and one in fifth grade, each need a quick way to see at the end of a history lesson what the children understood. Anthropic's `k12-lesson-plan-creation` skill, included with Claude for Teachers, closes each social studies lesson with an exit ticket, in which students answer the lesson's supporting question using evidence from the sources, and it sizes the ticket by grade band. For K–2 there are two options: a drawing plus 1–2 dictated or written sentences, or a class discussion in which the teacher records the responses. For grades 3–5 the ticket is one paragraph using the claim-evidence-reasoning structure. The kindergarten teacher can collect drawings with a dictated sentence or two, and her colleague collects one paragraph from each fifth grader.